Every trial gets logged, which means reported statistics are adjusted for how many tests were run. Data exploration, feature engineering, and testing shift further onto Claude, leaving quantitative researchers more time to judge which ideas deserve capital. Anthropic presents these results as the outcome for front-office quant research in its guide "The AI Investment Firm".